**Q: I heard MCP tunnels on Claude Platform are secure out of the box. So there's nothing left for my team to harden, right?**

That is only half true. MCP tunnels, which are in research preview on Claude Platform, do come with strong defaults built into the architecture. There are three: outbound-only connectivity, end-to-end encryption, and IP validation.

Those defaults don't settle the security of the whole deployment, though. How secure your tunnel stack is (the components you run, such as the proxy and cloudflared) also depends on how you configure and operate it. Your share of the work includes requiring OAuth on each MCP server, narrowing `upstream.allowed_ips`, rotating the server certificate and tunnel token, keeping images updated, and watching the logs.